**Q: Claude Design needs a paid subscription, right? I'm on Free.**

It doesn't. Claude Design comes with every Claude plan, Free included, and so do Claude Slides, Claude Docs, Claude Whiteboards, and Claude Sheets. Two caveats apply. Anthropic's Claude Design product page says Claude Whiteboards and Claude Sheets are rolling out now, so you may not see them yet. On the Free plan, boards also can't be shared by link or invite.

Paying does add other products. Paid plans add Claude Data, and Team and Enterprise plans also get Claude Motion.